Reading dozens of files directly in the main conversation of a Claude Agent SDK application piles all of that content into the main agent's context. Handing the exploration to a separate agent instance avoids the buildup, since the file contents stay in that instance's own conversation and the parent gets back only a concise summary. A subagent such as `research-assistant` works this way, and the benefit it provides is called context isolation.